**Get Bundle Repositories in brief**

Get Bundle Repositories is the read request for a Claude Tag Bundle's repository access in the Claude Tag API, which is in beta and available to Claude Enterprise organizations only.

* **Contents:** the write access list and the read-only list, together in one response.
* **Pagination:** none.
* **Order:** each list is sorted by Unicode code point, with case ignored.
* **Names:** whatever GitHub calls the repository or GitHub organization at the moment of the request, so a rename on GitHub changes the entry in later reads.